**What Anthropic's crawlers do at a technical barrier**

Website owners sometimes put barriers in front of content and want to know whether a crawler will try to get around them. Among Anthropic's data collection principles is respect for such anti-circumvention technologies, and it covers ClaudeBot, Claude-User and Claude-SearchBot. If a page on a crawled site sits behind a CAPTCHA, for instance, Anthropic makes no attempt to get past that challenge.